The agent builder in a catering-quotes product fails with a 400 whenever a user unticks "allow ad-hoc helpers" without picking any saved helper first. The request it sends contains this block:

```json
"workflows": {
  "type": "enabled",
  "inline_agents": { "type": "disabled" },
  "predefined_agents": []
}
```

The rule comes from the `multiagent_20261001` config in Claude Managed Agents (beta, header `managed-agents-2026-04-01`). Enabled `workflows` and enabled `subagents` each take an optional `inline_agents` setting, either `{type: "enabled"}` or `{type: "disabled"}`, and it is enabled when omitted. Disabling it while `predefined_agents` is empty returns a 400. Two fixes work: leave `inline_agents` at its default, or list at least one agent before disabling it.

```json
"workflows": {
  "type": "enabled",
  "inline_agents": { "type": "disabled" },
  "predefined_agents": ["agent_abc123"]
}
```

The builder needs the same check for `subagents`.